**Worked example: a search tool limited to one documentation site**

A team uses the `anthropic_beta_agent` resource from the Anthropic Terraform provider, currently in public beta, to define an agent that answers questions from the pages at docs.example.com. Its users are in Los Angeles. The team writes these attributes inside the block `tools.agent_toolset_20260401.configs.web_search`:

```terraform
enabled         = true
allowed_domains = ["docs.example.com"]
user_location = {
  city     = "Los Angeles"
  region   = "California"
  country  = "US"
  timezone = "America/Los_Angeles"
}
```

The first line makes web search enabled and available to Claude. Because the tool's own Boolean `enabled` overrides the toolset's `default_config` setting, this value applies whatever the default says.

The list of strings in `allowed_domains` limits the tool to results whose host is docs.example.com or one of its subdomains.

The `user_location` value supplies an approximate location for localizing results. All four fields are optional strings. The `country` value has to be a two-letter ISO 3166-1 code in uppercase, and `timezone` takes an IANA identifier.

Later the team decides to search more widely while keeping out one advertising host. That calls for `blocked_domains`, a list of strings that stops the tool from ever returning results whose host is a listed domain or a subdomain of one. The two filters cannot be combined, so the team removes `allowed_domains` and puts this line in its place:

```terraform
blocked_domains = ["ads.example.com"]
```